# Five misconceptions about resuming a paused Claude turn

Resumable Messages, in beta on the Claude API with the header `resumption-2026-10-08`, lets a paused response continue when the client returns its resumption token. Several natural assumptions about the feature are wrong.

**"Every response gets its own assistant message."** One turn means one message. The complete blocks of all responses collect in a single `assistant` message at the end of `messages`. A third request extends that message and uses the token of the second response.

**"The resume is a chance to rework the request."** The resuming request is the earlier request sent again. Only the fields that the feature allows to change may differ. One addition is required: if a response of the turn returned a `container`, the container ID is sent as well.

**"A `tool_use` block always needs its result."** While resuming a paused turn, a complete `tool_use` block, which is Claude's call to a client tool, goes back without a `tool_result`.

**"A retry is free and harmless."** The API bills each request that it serves, and retries count. A turn therefore needs a budget of its own. A retry of a failed resuming request can also run server tools a second time.

**"Automatic resuming removes the setup work."** There are two ways to finish a turn. The SDK can resume automatically, or the application can enable the feature on the first request and send back each token until the turn ends. Both share the same precautions. In particular, a client that limits the duration of a whole request must set that limit to the server timeout or higher. The server timeout is one of the points at which the API can pause a turn, and the client has to wait long enough to receive that response.